The rename looked finished. A developer at a film post-production house changed `render_queue` to `render-queue` in the configuration, yet editors still get nothing when they ask Claude about pending renders.

The render tool is a Model Context Protocol (MCP) server reached over an MCP tunnel in Claude Enterprise. Swapping the underscore for a hyphen was right: a wildcard certificate doesn't cover underscores, which makes the tunnel's proxy log `tls handshake failed` for each request. Editing the route name is only the first of three steps, though, because the connector URL changes with that name.

1. Rename the route with hyphens.
2. Apply the configuration change.
3. Add the connector again, using the new URL.

The URL's subdomain must match a route in each install. On Docker Compose, the name must also be under `servers` in `config/tunnel-client.yaml`.